**Showing users what arguments Claude sent to our MCP server**

*I'm building a little activity feed in Go: "called X on server Y with these arguments." The requests use the Claude API's MCP connector. Where in the response do I find those three things?*

They are all on one block type. With the MCP connector (beta, called through `client.Beta.Messages.New`), each MCP tool call shows up in `response.Content` as an `anthropic.BetaMCPToolUseBlock`. Call `block.AsAny()` on each content block and switch on the type. `ServerName` identifies the server, `Name` is the tool, and `Input` holds the arguments.

```go
for _, block := range response.Content {
    switch b := block.AsAny().(type) {
    case anthropic.BetaMCPToolUseBlock:
        fmt.Println("call:", b.ServerName, b.Name, b.Input)
    }
}
```

The outcome of the call is a separate block type, `anthropic.BetaMCPToolResultBlock`, found in the same `response.Content` slice.